**Q: When I start Claude Code with `--worktree` and a relative `--add-dir`, which folder does the Bash sandbox actually get?**

It depends on where the relative path points, and Claude Code 2.1.327 (November 17, 2026) changed two cases.

For a folder beside the launch folder (the folder you started Claude Code from), the Bash sandbox now gets that folder, not one beside the worktree.

For a relative path above the launch folder, such as `..`, some `--worktree` starts were changed to give the Bash sandbox, and a `--bg` session, only the worktree:

```bash
claude --worktree --add-dir ..
```

The second change applies to some starts rather than all of them, so don't count on `..` opening the parent folder to the sandbox.